Every saved novel outline in a fiction-plotting tool on `claude-sonnet-5-6` has carried the same patch since a bug rewrote old messages. Each Claude API request sends the beta header `thinking-binding-controls-2026-08-01` with `prefix_mismatch_behavior: "drop_block"`, which discards thinking blocks that fail the prefix check. The bug is fixed, and the developer asks whether the patch is permanent.

It can be retired per conversation. The `input_transformations` array lists each block the API dropped. He removes those blocks from the stored history and keeps the thinking Claude has produced since. If nothing else has changed, the conversation then passes with:

```json
{
  "thinking": {
    "type": "adaptive",
    "block_binding": {
      "prefix_mismatch_behavior": "error"
    }
  }
}
```

Fixing the code alone isn't enough, because a saved conversation still holds the old change until the invalid blocks are out of its history.